# Code review: a new Claude Code managed settings file for Claude Desktop

An administrator submitted this new managed settings file for computers moving to Claude Desktop v7.37095.0 (2026-11-24):

```json
{
  "disableRemotePreviewScripts": true,
  "allowManagedHooksOnly": true,
  "fileCheckpointingEnabled": false,
  "syncClaudeAiPlugins": false
}
```

**Blocking: the merge key is missing.** A new file that sets `disableRemotePreviewScripts` or `allowManagedHooksOnly` needs `"parentSettingsBehavior": "merge"` to keep Desktop's policy. Please add it.

**`disableRemotePreviewScripts`.** v7.37095.0 extended this key and `disableBrowserExternalNavigation` to the Files pane. With either one `true`, SSH and WSL `.html` files appear as code.

**`allowManagedHooksOnly`.** In third-party (3P) deployments, placement decides the effect. On a person's computer it keeps plugins' `hooks` folders off SSH hosts and also stops those hooks locally. On an SSH host it stops them on that host.

**`fileCheckpointingEnabled`.** With `false`, local Code sessions save no file snapshots as of this release, and Rewind restores the conversation only. Confirm that this is intended.

**`syncClaudeAiPlugins`.** When it is `false`, Code sessions usually start without the plugins it syncs, and that includes required plugins and their hooks. `syncClaudeAiSkills` does the same for skills. Third-party deployments don't get this content.

**If the policy goes into the Windows registry.** For 3P deployments, the release changed how Claude Code on Windows, outside WSL, reads `HKLM\SOFTWARE\Policies\ClaudeCode`. That key can replace some Desktop managed settings, as `managed-settings.json` can, and the merge key in each one you have usually prevents it. Validate the JSON first, because Claude Code won't start when the key holds invalid JSON.